**Limits of the Claude for M365 export script on Windows**

The Windows export script in the `claude-for-msft-365-install` plugin can miss a store (the folders holding the add-in's chats and skills) and still finish without an error. It also replaces any earlier export in the same folder. Two manual steps compensate. First, copy every store in Office's `Wef\webview2` folder. Second, search the drive for folders starting with `https_pivot.claude.ai_0` that undoing a store swap moved out, skipping the Office folder and the output folder. Give each set its own new subfolder of the output folder, and record the path it came from.